**TwinMind and Its Claude Connector**

TwinMind is an AI meeting memory app that appears in the Claude marketplace with the tagline "AI notes & Memory." Its listing describes an app that captures and transcribes meetings automatically and then makes the resulting material searchable and retrievable directly from Claude. A connector, in this setting, is the link that gives Claude access to an outside product through a set of tools that Claude can call.

The TwinMind connector supplies four such tools:

- `fetch`
- `search`
- `summary_search`
- `todo_search`

It works with the TwinMind account that the user already has.

TwinMind's listing also makes a claim about how the product differs from others. It contrasts TwinMind with "reactive AI tools" and says that TwinMind builds a persistent memory of a user's work conversations. The result, according to the listing, is that Claude has the context of "what was said, decided, and promised" and the user does not have to explain any of it again. This comparison is TwinMind's own description of its product.

The arrangement therefore has two parts. TwinMind does the capturing and transcribing of meetings and holds the memory of them, while Claude reaches that record through the connector's four tools.